**I'm writing the tool behind a Claude Code `command` plugin source. It prints a couple of progress lines and then the folder path. Is that fine, and does the folder have to be the same each time?**

The progress lines on stdout will break it. The command in a `command` plugin source must print exactly one line on stdout, the absolute path of the plugin directory, and exit 0 within `timeout` seconds, which defaults to 60. Claude Code fails the install or update if the command exits non-zero, runs longer than `timeout`, or prints anything other than one absolute path.

The path is allowed to differ from one run to the next. Whichever directory you print must hold the complete plugin by the time the command exits.